The `cma-sandboxes` Helm chart and the Docker Compose stack for self-hosted Claude Managed Agents start each session's worker in a container or pod of its own. A worker is the program that runs the agent's shell and file tools, and it doesn't isolate the shell. If you launch a worker yourself, put it in a disposable container or VM that holds nothing you need to protect.